Who holds the credential when an agent's commands run on your own servers? The infrastructure owner at a hotel-booking startup asks this while listing what her team would inherit by hosting a rate-audit agent's tools.

With a self-hosted sandbox in Claude Managed Agents (beta), the startup runs a worker, the program that executes the agent's bash and file tool calls. That worker authenticates with an environment key. Her list therefore includes the key, the hosts the worker runs on, and the hardening of those hosts. All three are the startup's to operate. On Claude Platform on AWS and Claude Models on Google Cloud (Anthropic managed), the worker uses the platform's credentials in place of an environment key.

The alternative, a cloud environment with an Anthropic-managed sandbox, leaves her list empty: the team operates nothing.